**Stopping span deliveries from Claude Platform on AWS**

To stop deliveries to an OpenTelemetry destination through Claude Platform on AWS, send a SigV4-signed request whose body sets `state` to disabled. Spans produced while it is disabled aren't delivered later.

```bash
curl https://aws-external-anthropic.$AWS_REGION.api.aws/v1/organizations/telemetry_destinations/$DESTINATION_ID \
    -H 'Content-Type: application/json' \
    -H 'anthropic-version: 2026-10-21' \
    --aws-sigv4 "aws:amz:$AWS_REGION:aws-external-anthropic" \
    --user "$AWS_ACCESS_KEY_ID:$AWS_SECRET_ACCESS_KEY" \
    -H "x-amz-security-token: $AWS_SESSION_TOKEN" \
    -H "anthropic-workspace-id: $ANTHROPIC_AWS_WORKSPACE_ID" \
    -d '{"state": {"type": "disabled"}}'
```

Any other change uses the same URL, options and headers with a different body, which must contain one field or more. This call is the AWS form of Update a Telemetry Destination.